**The question to ask before making a group administrators**

Would you trust every member of this group with all users' MCP tokens? On a self-hosted Claude Managed Agents server, the answer has to be yes before the group becomes administrators, because an administrator is able to start a session with any user's vault. Write out the exact name of each group that passes, such as `cma-admins`, in the single sign-on `roles` mapping. Only those groups should receive `role: admin`.